The BoldTrail BackOffice plugin for Claude lists a group of tools concerned with checklists and tasks in real estate transactions. The checklist tools include `add_transaction_checklist`, `add_transaction_checklists`, `delete_transaction_checklist` and `apply_buyer_offer_checklist_template`. The task tools include `create_transaction_checklist_task`, `complete_transaction_task`, `complete_buyer_offer_task` and `approve_task_exemption`. The singular `add_transaction_checklist` and the plural `add_transaction_checklists` are listed as two separate tools.